The rate limit on Anthropic's Compliance API is 600 requests per minute for each parent organization. That allowance is shared across every key, every linked organization, and every `/v1/compliance/*` endpoint. The remote session endpoints, which are used in retrieving session transcripts, carry a second request budget on top of the shared one. The local session endpoints have no such second budget.